**Q: What yardstick are figures measured against in a `/pre-meeting` prep doc, and how is it worded?**

The Data Note near the top of the document names it on a line labeled Reference. The `/pre-meeting` template in Anthropic's Claude for Financial Advisors plugin gives four possible forms:

- "IPS dated [date]", where IPS is the investment policy statement
- "assigned model [name], as of [date]"
- "stated tolerance captured by [the meeting-intelligence tool]"
- "no stated reference on file"

The wording chosen there governs the whole document. Every figure that carries a reference must name it in exactly that form, and this includes the figures in the Executive Summary.